**Tired of typing "a bit slower, different easing" into the Claude Code terminal. Any way to try values or see options myself?**

An artifact handles both. It is an interactive web page that Claude Code publishes to claude.ai on Pro, Max, Ultra, Team, and Enterprise plans. Ask for sliders, toggles, or input fields bound to whatever you are adjusting, and you can explore values directly:

```text
Build an artifact with sliders for the easing curve, duration, and delay so I can try values on this transition. Show the animation live as I move them.
```

For choosing between alternatives, ask for several variants on one page so you can evaluate them against each other. That works for layouts, copy, API shapes, or implementation plans.